**How `estimated_overage_spend` is allocated**

`estimated_overage_spend`, a field of the Claude API's Get Skill Usage response (`GET /v1/organizations/analytics/skills`; Claude Enterprise plan, `read:analytics` key), takes each member's daily post-discount, pre-credit metered overage spend and allocates it across the skills that member used. It shares its cost basis with the organization's spend reporting and the Cost & Usage API, which makes per-skill figures directly comparable to them. Spend with no skill attribution is not represented, including any member-day without skill invocations. As a result, skill rows sum to at most those totals.